**Client authentication does not cover Claude API calls**

Client authentication, in Claude Platform's Linked billing beta, proves that a request to `auth.claude.com` (Anthropic's authorization server) comes from your OAuth app. It does not give your back end a way to call the Claude API as the operator service account, the account that bills linked customers. That job belongs to the service account's own federation rule. The two are separate mechanisms, and setting up an app involves configuring both of them.